**Q: I have an allow rule for the `Artifact` tool, yet Claude Code prompted me when publishing from a file outside my project. Shouldn't the rule cover it?**

It doesn't. Outside `bypassPermissions` mode, when Claude publishes an artifact (a live page on claude.ai) from a file it can't read without your approval, Claude Code either asks before publishing or refuses the file. In auto mode, the classifier reviews such publishes. An allow rule for the `Artifact` tool isn't treated as approval here. To let Claude read a file outside your working directories without approval, add the file's folder as a working directory. Use the `--add-dir` flag when launching Claude Code, or run `/add-dir` during the session.